**Can Claude take a file in one format and give it back in another? Say, a PDF report that I need as slides?**

It can. Anthropic calls this cross-format work in its September 9, 2025 announcement of Claude's file creation feature, and your case is one of its examples: upload a PDF report and get PowerPoint slides. Two other examples are sharing meeting notes to get a formatted document, and uploading invoices to get organized spreadsheets with calculations. According to Anthropic, Claude handles the tedious work and presents the information the way you need it.